Andrew White and Sam Rodriques founded FutureHouse after experiencing information overload in biological research firsthand as scientists. They saw AI as the only viable path to scaling scientific knowledge processing beyond human limits. Rodriques, Co-Founder and CEO, said: "Even if we had all the information we needed to understand how biology works, we wouldn't necessarily know it, because no one has enough time to read and synthesize all the scientific literature."